**Porting notes: carrying a tool configuration from Python to other languages**

A service creates its Claude Managed Agents (beta) agent with the Python SDK, and the team plans to reproduce the configuration elsewhere. The starting point enables the built-in toolset without `web_fetch`:

```python
agent = client.beta.agents.create(
    name="Coding Assistant",
    model="claude-opus-5-6",
    tools=[
        {
            "type": "agent_toolset_20260401",
            "configs": [
                {"name": "web_fetch", "enabled": False},
            ],
        },
    ],
)
```

**To C# or Go.** The array of per-tool settings is called `Configs`. Each entry is identified by `Name`, whose value is still the tool's name, for example `web_fetch` or `grep`. The optional field that repeats the same value, `type` in JSON, is `Type`.

**Confirmation rules.** An entry can also set `permission_policy`, which determines whether that tool's calls run unconfirmed, need confirmation, or are passed to the server for evaluation one call at a time. C# and Go spell the field `PermissionPolicy`, while Java and PHP spell it `permissionPolicy`.

**To Terraform.** The configuration moves into the `tools` argument of an `anthropic_beta_agent` resource, and the shape changes: the toolset and each tool appear as keys. This version disables `web_search` as well as `web_fetch`:

```hcl
tools = [
  {
    agent_toolset_20260401 = {
      configs = [
        { web_fetch = { enabled = false } },
        { web_search = { enabled = false } },
      ]
    }
  },
]
```